`$file->id` links the two steps of the Claude Files API workflow in the Anthropic PHP SDK (0.43.0 or later, no beta header). Step one, `$client->files->upload()`, returns the `$file` object. Step two, `$client->messages->create()`, refers to the upload by that ID.

```php
use Anthropic\Core\FileParam;

$file = $client->files->upload(
    file: FileParam::fromResource(fopen('upload_me.txt', 'r'), contentType: 'text/plain'),
);

$message = $client->messages->create(
    model: 'claude-opus-5-6',
    maxTokens: 1024,
    messages: [['role' => 'user', 'content' => [
        ['type' => 'document', 'source' => ['type' => 'file', 'fileID' => $file->id]],
        ['type' => 'text', 'text' => 'Summarize this document.'],
    ]]],
);
```

If the referenced file has expired, the message fails.